**Design note: two ways Claude products work around a limited context window**

**Constraint.** The context window is the maximum amount of context Claude can hold. One conversation can outgrow it, and a new conversation begins without the full context of earlier ones. These are separate problems, and Claude products answer each with its own mechanism.

**Within one conversation: compaction.** Compaction lets Claude continue a single conversation beyond the context limit. The app initiates it. When a request might overload the window, the app withholds the user's next turn. It passes the conversation so far to Claude with a prompt along the lines of "attached is a conversation between a human and a model. Please produce a summary of everything that has happened so far." The resulting summary replaces the history, and only then is the withheld query handed to Claude to answer. The tradeoff is that summarizing may drop details.

**Across conversations: written memory.** Written memory keeps important details in context over multiple conversations. Claude writes important information down, and a later instance of Claude reads it back at the start of the next conversation. The storage place is product-specific. Claude Code reads CLAUDE.md files found throughout a codebase, whereas claude.ai holds memory in its settings. The write-then-read process is shared by both.

**Comparison.**

| | Compaction | Written memory |
|---|---|---|
| What Claude writes | A summary of the conversation so far | A note of important information |
| When it enters context | When the window nears its limit | Before the user's first message in a later conversation |
| What it spans | One conversation | Several conversations |

Both mechanisms act on the context. Neither is parametric memory, the built-in knowledge held in the model's weights.